**Briefing: the Whenever plugin in the Claude marketplace**

Whenever is one of the plugins listed in the Claude marketplace on claude.com. Its listing sits at https://claude.com/marketplace/plugins/whenever and describes the plugin in a single sentence: "Build and manage Whenever workflow automations from Claude."

That sentence names two activities and a place. The activities are building workflow automations and managing them. The automations in question are Whenever's, and the place from which a user works on them is Claude.

Under the heading "What's included", the listing shows the contents of the plugin. One item appears there:

- **Name:** Whenever
- **Type:** Connector
- **Connects to:** mcp.whenever.dev

A connector, as the entry presents it, is a part of the plugin that links to a named address. For this plugin the address is mcp.whenever.dev.

The name Whenever therefore does three jobs on the page. It is the title of the plugin, it identifies the workflow automations that the plugin lets a user build and manage, and it is also the name of the one connector bundled with the plugin. The listing carries an "Add to Claude" link, which is marked as opening in a new tab.